A competitive intelligence researcher has gathered dozens of registry records and a stack of papers about rival drugs. She wants to know what happens to that evidence before any probability gets calculated.

In the Clinical Trial Forecast skill, from Anthropic's anthropics/life-sciences repository, the first three of five phases handle this groundwork.

Phase 1, Registry, ranks related trials from the records she supplied. Phase 2, Trial cards, writes a fact card for each key trial from a 24-item checklist, and a second agent checks the numbers. Phase 3, Research, answers questions from her files and re-derives the key numbers.

Separate sub-agents (helper agents) carry out each step so that none checks its own work, which is why the agent verifying a card's numbers is a different one from its author. The Model and Report phases come afterward.